**Our product photos already live on a CDN. Do I have to download each one in my Node service before Claude can describe it?**

No. The Claude API accepts a link. With the TypeScript SDK (`@anthropic-ai/sdk`), build an image content block whose `source` has `type: "url"` and a `url` field holding the address. Place it in the `content` array of the user message and follow it with a text block that says what you want:

```typescript
const response = await client.messages.create({
  model: "claude-opus-5-6",
  max_tokens: 16000,
  messages: [
    {
      role: "user",
      content: [
        {
          type: "image",
          source: { type: "url", url: "https://example.com/image.png" },
        },
        { type: "text", text: "Describe this image" },
      ],
    },
  ],
});
```

Swap in your CDN address for the example URL. Reading and encoding the file yourself belongs to the other source type, base64.